**Prompts for monitoring literature, publications and funders in Claude**

"Which bioRxiv preprints have been published in Nature journals in the past 6 months?" is a publication tracking request. Asking for the neuroscience preprints on Alzheimer's disease posted in the last 30 days is literature monitoring. "Show me bioRxiv preprints funded by the Wellcome Trust and track their publication outcomes" is funding agency output monitoring, where a funder can be identified by its ROR ID (an organization identifier). All three kinds of request are typical work for Claude's bioRxiv connector.